**Q: Our current Bedrock model ID carries a geography prefix. I was going to keep it and change only the model name to Claude Sonnet 5.6. Safe?**

Not without checking, because Claude Sonnet 5.6 might not take the prefix you use today. Look up which prefixes the model accepts on Amazon Bedrock before you switch.

The prefix controls routing. In `global.anthropic.claude-sonnet-5-6`, the ID for the `bedrock-runtime` endpoint, `global` lets AWS route your requests worldwide. Keeping requests within a single geography requires that geography's prefix instead. Moving to the `global` ID would therefore drop the restriction that your current prefix provides, so settle the prefix question first.